**Undefined `time_t` or `AudioType` when building a Zoom Linux app**

If the compiler reports an undefined type such as `time_t` or `AudioType` in a Zoom Meeting SDK for Linux project, start by finding out which header defines it. The Zoom plugin's guide also suggests ordering related SDK headers by dependency, and placing `<ctime>` and `<cstdint>` ahead of any SDK header. It treats these errors as include order issues, which arise because certain SDK headers leave out the headers they depend on.

```cpp
#include <ctime>
#include <cstdint>
#include "meeting_service_interface.h"
```